An office manager is scripting mailing letters and needs the street and the city of each address on separate lines. In most code he would put a newline character between them and move on.

The `docx` JavaScript library is handled differently. The docx-js.md tutorial in the docx skill of the Resume Generator demo (Anthropic's claude-agent-sdk-demos repository) says never to use `\n` for line breaks. A `TextRun` is a stretch of text inside a paragraph, and a string like "Line 1\nLine 2" inside one is marked as wrong. Every line gets its own `Paragraph` element holding its own `TextRun`:

```javascript
// Wrong
new TextRun("Line 1\nLine 2")

// Correct
new Paragraph({ children: [new TextRun("Line 1")] }),
new Paragraph({ children: [new TextRun("Line 2")] })
```

His address block therefore becomes two paragraphs, one per line.